A shell script full of hand-written HTTP calls keeps a theatre box office's ticketing assistant up to date. Whoever changes the prompt must remember to run it, and the script is the only record of the current setup.

For Claude Managed Agents, the recommended replacement is to define agents and environments as version-controlled files and sync them with the `ant` CLI. An agent is the saved configuration of model, prompt and tools. An environment is the template for provisioning the container where tools execute. Both are relatively static resources, which suits them to files. The sync command is:

```bash
ant apply
```

It can be run by hand or from CI. The box office can start by running it manually after an edit, then move it into the pipeline so that merged changes get synced. Sessions stay out of these files, because the application drives them through the SDK.